Studies in the NIH Intramural Research Program, and no others, can cover informed consent in their protocol with a statement that references compliance with the policies and procedures of the NIH Human Research Protections Program. FDA-Clinical-Protocol-Template.md, bundled with the clinical-trial-protocol skill in Anthropic's anthropics/healthcare repository, treats such a statement as adequate for Subsection 10.1.1, Informed Consent Process.